**Where the Markdown files in `files/research_notes/` come from**

After a run of the Claude Agent SDK's Python research demo, the `files/research_notes/` folder holds Markdown files with findings gathered from the web. The agents that produce them work with the `WebSearch` tool and the `Write` tool, and each one saves its own findings there. They are the Researcher subagents, helper agents spawned by the Lead Agent in the Multi-Agent Research System (`research-agent` in the `anthropics/claude-agent-sdk-demos` repository).